**Q: I operate a Claude apps gateway. How do I choose which TLS key exchanges it offers on outbound connections, and what can break?**

On the gateway host, set `CLAUDE_GATEWAY_KEY_EXCHANGES`, available in Claude Code v2.1.348 or later. The value is a colon-separated list of the TLS key exchanges the gateway offers when it connects out, with your preferred choice first:

```bash
export CLAUDE_GATEWAY_KEY_EXCHANGES="X25519MLKEM768:P-384:P-256:X25519"
```

Watch for two failures. If a server accepts none of the listed key exchanges, it refuses the connection. If the list contains a name the gateway doesn't know, such as a typo, the gateway won't start.

Database traffic is a special case: Postgres connections use this list only when their mode is `sslmode=verify-ca` or `sslmode=verify-full`.